**Handing a conversation to a differently instructed agent**

A planner agent finishes its part, and a reviewer with another system prompt should pick up the same history. A message thread (Claude API beta, header `message-threads-2026-08-12`) that already has a response won't accept that change in place. Copy the thread and set the new `system`, `tools` or fixed field on the copy before it sends anything, since its opening turn creates a new thread. The copying method is `thread.fork()`. If the model has preserved thinking, though, skip the fork for `system` or `tools` changes: it keeps thinking blocks, so use the params and omit them.